**Q: Prompt caching was working in my Messages API chat, then `cache_read_input_tokens` dropped below the previous turn's value. What should I check first?**

That count shows how many tokens were read from the cache, and a drop usually has one of three causes:

1. **An earlier message changed.** The API reads from the cache only when earlier messages match exactly, so resend them as first sent.
2. **More than five minutes passed between requests.** The cache expires five minutes after the start of the most recent request that used it.
3. **One request added 20 or more content blocks.** The API looks for cached text only among the last 20 blocks, and each document is one block.

If the cause is still unclear, cache diagnostics on the Claude API report what changed since the previous request.